**Finding what an organization webhook receives, and where**

Which event types reach an Anthropic organization webhook endpoint, and at which address, can be read in Terraform. The destination is an HTTPS URL, exposed as a String that the schema marks Sensitive, under the name `url`. The delivered event types are exposed as a Set of String under the name `enabled_events`. Each is a read-only attribute of `anthropic_beta_organization_webhook`, a data source in the public beta Anthropic Terraform provider.